**Managed settings for a team on Claude Models on Google Cloud (Anthropic managed)**

A managed settings file on each developer's machine carries the Claude Code configuration when a team uses Claude Models on Google Cloud (Anthropic managed). Put this `env` block in it, with the team's own project ID and workspace ID:

```json
{
  "env": {
    "CLAUDE_CODE_USE_ANTHROPIC_GOOGLE_CLOUD": "1",
    "ANTHROPIC_GOOGLE_CLOUD_PROJECT": "my-project-id",
    "ANTHROPIC_GOOGLE_CLOUD_WORKSPACE_ID": "wrkspc_01ABCDEFGHIJKLMN"
  }
}
```

Two steps remain per person. Grant each developer the `roles/claude.user` IAM role on the project, and have each run `gcloud auth application-default login` on their own machine.